# Worked example: reading a List Connector RBAC Roles response

An administrator of a Claude Enterprise organization calls the List Connector RBAC Roles endpoint of the beta Connectors API for one Connector. The IDs below are placeholders.

```json
{
  "data": [
    {
      "connector_id": "mcpsrv_example",
      "granted_via": "all_connectors",
      "permission": "allow",
      "rbac_role_id": "rbac_role_first",
      "type": "connector_rbac_role"
    },
    {
      "connector_id": "mcpsrv_example",
      "granted_via": null,
      "permission": "blocked",
      "rbac_role_id": "rbac_role_second",
      "type": "connector_rbac_role"
    }
  ],
  "next_page": null
}
```

Both objects in `data` are of the type `BetaConnectorRBACRole`: a fixed `type` of `connector_rbac_role`, a `connector_id` starting with `mcpsrv_`, an `rbac_role_id` starting with `rbac_role_`, plus `permission` and `granted_via`. Role names are absent. To show a role's `display_name`, the administrator calls the Get RBAC Role endpoint, which has its own scope requirements.

The second role is listed even though it grants nothing, because the endpoint returns an entry for every RBAC Role the organization has, ordered as the List RBAC Roles endpoint orders them. An organization without RBAC Roles would have received an empty `data` array.

For the first role, `all_connectors` means that its grant on all connectors is the only thing granting this one. A tool-access grant on this connector or on one of its tools would have produced `connector`. The null on the second role is what accompanies a `permission` of `blocked` or `unknown`. The field tells where a grant exists, not which grant determined the level.

Suppose a member whose organization role is `managed` holds both roles. That member may use the connector, since one granting role suffices, subject to the Connector's `enabled` switch and `tool_policies`. Members with other organization roles are not limited by RBAC Roles.